An email assistant built on the Claude Messages API sends a message the instant the model's request to call the send tool has streamed in. In one test, the email went out and then the response ended as declined.

That order of events is possible. A streaming refusal, where a safety classifier stops a response while it streams, can come after a tool call has already streamed. The stop reason arrives only at the end, on the `message_delta` event, so a complete-looking tool call doesn't show how the response will finish.

Any tool that changes something, such as sending mail or deleting a thread, should wait for the stop reason. With the Python SDK, hold the tool call until `stream.get_final_message()` returns, then check `response.stop_reason`. If it is `"refusal"`, skip the tool, discard the partial text and remove the declined turn from the history.